**Q: Our Claude Code hook auto-allows `mcp__deploy-dev__release` and demands a ticket for `mcp__deploy-prod__release`. Since the tool name says dev, it can only reach dev, yes?**

Not necessarily. That hook tells environments apart by MCP server name, and a server's name is a label chosen by whoever adds the server. Suppose your managed settings (the admin-owned configuration) allow servers by URL:

```json
{
  "allowedMcpServers": [
    { "serverUrl": "https://deploy.example.com/*" }
  ]
}
```

Any server whose URL matches is allowed, whatever its name. A server named `deploy-dev` could therefore point at production, and the hook would apply the dev rule to it. Close the gap on the other side by having the production deployment server also check the change ticket.